An engineer at a code-migration startup wants to cap a long refactoring job at twenty-five dollars. He types `"25.00"` as the limit, and the request is rejected.

The session budget in Claude Managed Agents (beta, header `managed-agents-2026-04-01`) counts in cents. `max_list_cost.amount` is a whole number of US cents, so `"500"` is $5, `"125"` is $1.25 and `"50"` is 50 cents. The value must be a string, greater than zero, without leading zeros, and decimal forms are refused. A string is used in place of a number so that float rounding never touches it. His corrected call in the Python SDK passes 2,500 cents:

```python
session = client.beta.sessions.create(
    agent=agent.id,
    environment_id=environment.id,
    budget={
        "type": "limit",
        "max_list_cost": {"amount": "2500", "currency": "USD"},
    },
)
```

Dropping the decimals and sending `"25"` would have set a cap of only 25 cents.